**Do I have to ask Claude for a project update every single afternoon, or can it post one on its own?**

One message is enough. With Claude Tag, a single Slack message in the project channel sets up a digest, a summary of project status, that posts every weekday:

```text
@Claude every weekday at 5pm, post a project digest: what moved today, what's blocked, and what hasn't been touched in three days.
```

The prompt carries both the schedule (every weekday at 5pm) and the content of the digest (movement, blockers, and untouched work). Claude draws on channel history and any connected trackers when it writes each one. Scheduled work can be listed or canceled later.